**Q: I assumed the RAG part of "Claude on Google Cloud" would only be embeddings. Does it touch keyword-style search or improving result order at all?**

It goes well beyond embeddings. The "Retrieval Augmented Generation" (RAG) module of the Claude Academy course "Claude on Google Cloud" begins with an introduction, text chunking strategies and text embeddings, then presents the full RAG flow and its implementation. After that come lessons on BM25 lexical search, a multi-index RAG pipeline, reranking results and contextual retrieval. For your two questions, look at "BM25 lexical search" and "Reranking results". The module ends with the "Quiz on Retrieval Augmented Generation".